**The four kinds of decline on the Claude API**

A decline on the Claude API takes one of four forms, and only the first triggers fallback, meaning a retry on another model.

- Safety classifier refusal: status 200 with `stop_reason: "refusal"`.
- Claude saying no in its own words: status 200 with ordinary text.
- Rejection by input or copyright validation: a 400 error.
- Rate limit, overload, or server error: a 429, 529, or 500 error.

The first form has an exception of its own. Server-side fallback doesn't retry a classifier's refusal when it belongs to an excluded category.